The night before an admin switches off activity recording in Claude Console, the developer of a real-estate listing generator starts writing a rushed export script. He fears that flipping the switch will wipe months of events that have already been captured.

Turning the Compliance API off does not delete anything that was already recorded. Those earlier events are kept, so the switch itself is no reason for an emergency backup. When the Compliance API is turned back on, recording resumes.

What he should weigh is the period in between. Activity that isn't recorded while the Compliance API is off can't be recovered later. The history before the switch-off survives, and new events are captured again after the switch-on, but ordinary activity from the off period stays missing.